`build-zoom-rest-api-app`, a skill of the partner-built Zoom plugin in anthropics/knowledge-work-plugins, includes five complete examples for the Zoom REST API. Meeting Lifecycle follows Create → Update → Start → End → Delete with webhook events. User Management covers CRUD (create, read, update, delete) on users, listing with pagination and bulk operations. Recording Pipeline downloads recordings via webhooks plus the API. Webhook Server is an Express.js server with CRC validation and signature verification. GraphQL Queries covers queries, mutations and cursor pagination.